**Q: Neat idea or bad idea: a "think harder" slider in my Claude Opus 4.5 chat UI that users can drag mid-conversation? We cache the message history.**

It will cost you cache hits. If the slider maps to `budget_tokens`, you're using extended thinking, the deprecated fixed-budget mode of the Messages API. Changing the budget between requests makes cached messages miss, even when the history itself is unchanged. A user who drags from 4,000 to 12,000 on turn five loses the cache hit on the earlier messages for that request.

Keep one budget for the length of a conversation. You could offer the slider when a chat starts and lock it afterward, so that every request in that chat sends the same `budget_tokens` value.